**I assumed the frontend-design example skill always pushes Claude toward loud, busy designs. Is that true?**

No. The frontend-design skill, printed as an example in Anthropic's November 19, 2025 article on creating Skills, does tell Claude to pick an extreme tone, but an extreme can be quiet. Its list of inspirations includes brutally minimal, luxury/refined and soft/pastel alongside maximalist chaos, retro-futuristic, organic/natural, playful/toy-like, editorial/magazine, brutalist/raw, art deco/geometric and industrial/utilitarian. These are offered as inspiration for a design true to the chosen direction. The skill says outright that bold maximalism and refined minimalism both work, because "the key is intentionality, not intensity."